A mobile developer bumped the version number inside his plugin's manifest but forgot that the team catalog lists a version too. Now the two files disagree, and he isn't sure which one Claude Code believes.

Running `claude plugin validate .` in the marketplace directory catches the mismatch for entries whose `source` is a local path. It prints a warning, not an error:

```text
Entry declares version "<a>" but <path>/plugin.json says "<b>"
```

The first value is the `version` in the marketplace entry, and the second comes from the plugin's own manifest. At install time, `plugin.json` is authoritative. The right edit is therefore to the marketplace entry: he changes its `version` to match `plugin.json`, leaves the manifest alone, and runs the validator again to confirm that the warning is gone.